**Can a shell command reach a path that `write` refuses?**

The path rules will not stop it. Picture a self-hosted Claude Managed Agents worker (beta) where `write` rejects a directory listed in `read_only_roots`, or where `read` cannot reach a directory missing from `allowed_roots`. A `bash` call aimed at the same location is checked against neither list. Both lists belong to `AgentToolContext`, the SDK's execution context for tool calls, and its confinement is not a sandbox. It applies only to `read`, `write`, `edit`, `glob` and `grep`.